Learning what preserved-thinking enforcement would cost an application on the Claude API takes more than the `thinking-binding-controls-2026-08-01` beta header. With only that header, failed thinking blocks on requests that get no error are recorded while the model's input is unchanged. Each request has to opt in to enforcement individually, and the switch for that is `prefix_mismatch_behavior`, located under `thinking.block_binding` and sent together with the header.